# `usage.cache_creation` in Claude Code's JSON output

`usage.cache_creation` is the part of a Claude Code JSON result that shows which prompt cache time to live (TTL) the main conversation's cache writes used. Produce it with a non-interactive run:

```bash
claude -p "hello" --output-format json
```

Inside it, `ephemeral_1h_input_tokens` reports tokens written with the one-hour TTL, and `ephemeral_5m_input_tokens` reports tokens written with the five-minute TTL. A `-p` run counts as part of the main conversation bucket.